**Tired of rewriting the token file between CLI steps**

*Our CI step lists members, then workspaces, then API keys with `ant`, using workload identity federation env vars. I fetch a new GitHub Actions JWT before each line. Anything tidier?*

```bash
ant beta:organization:users list
ant beta:organization:workspaces list
ant beta:organization:api-keys list
```

Use a federation profile in place of the federation environment variables. Each `ant` command is a new process, and by default a JWT with a `jti` claim, which GitHub Actions tokens have, is accepted only once. That is why you currently need a fresh JWT per command. A federation profile saves the access token between commands, so later Admin API commands can use the saved token without your supplying another single-use JWT for each new process.